To drive an embedded Zoom meeting with async code, a web app needs a client instance whose setup and join steps it can await, as in `await client.init(...)` followed by `await client.join(...)`. The instance comes from `const client = ZoomMtgEmbedded.createClient();`, after the line `import ZoomMtgEmbedded from '@zoom/meetingsdk/embedded';`. This is the pattern for Zoom Meeting SDK Web Component View shown in the `zoom-meeting-sdk-web` skill of the partner-built Zoom plugin.